Agent Skills that fetch data from external URLs carry particular security risk. A Skill is a package of instructions, code and resources that Claude uses when relevant, and content it pulls in from outside might contain malicious instructions. The danger extends to well-intentioned work: a trustworthy Skill can be compromised if the external dependencies it relies on change over time.